Two paths that match except for capitalization, Unicode normalization, or a trailing dot or space can keep a plugin version from being checked by the content scan in the Claude Plugins API. Highly repetitive content is another cause. A Git-synchronized plugin holding `read.md` and `Read.md` shows the first problem, which is solved by giving one file a different name. After the files are changed, store them as a new version; a rescan of the old archive gains nothing. The `content_scan` object reports this outcome as `status` `errored` with `reason` `scan_invalid_archive` (hyphenated for requests that send the `ce-plugins-2026-09-01` beta).